Building, comparing, editing and applying cloud commitment plans through Claude is supported by a connector with a group of plan-related tools. Two are named for actions: `apply_commitment_plan` and `copy_commitment_plan`. Three refer to covered resources: `commitment_plan_covered_resources`, `commitment_plan_covered_resources_attributes` and `commitment_plan_covered_resources_summary`. The others are `commitment_plan_comparison`, `commitment_plan_details`, `commitment_plan_line_items`, `commitment_plan_recommended`, `commitment_plan_renewal_commitments`, `commitment_plan_template_details` and `commitment_plans_default`. All of them belong to the Archera connector in the Claude marketplace.